Tool results go back to Claude as a user message, placed after the reply that asked for them. In the beta Anthropic Rust SDK that means two chained `add_message()` calls followed by another `create(&params)`. The results come from iterating `tool_uses()`, decoding each input with `parse_input()` into the tool's struct (here `GetWeather`), and wrapping the answer with `result()`. The exchange repeats for as long as the stop reason is `Some(StopReason::ToolUse)`.

```rust
let mut reply = client.messages().create(&params).await?;
while reply.stop_reason == Some(StopReason::ToolUse) {
    let results = reply
        .tool_uses()
        .map(|call| {
            let GetWeather { city } = call.parse_input()?;
            Ok(call.result(format!("It's sunny in {city}")))
        })
        .collect::<anthropic::Result<Vec<_>>>()?;
    params = params.add_message(reply).add_message(MessageParam::user(results));
    reply = client.messages().create(&params).await?;
}
println!("{}", reply.text());
```